**A new API version came out while my app was deployed**

*Slightly nervous here! We shipped a desktop app built with the Anthropic C# SDK, and customers rarely update it. Do those installed copies get flipped to a newer Claude API version on release day?*

They don't. Those builds contain a particular major version of the `Anthropic` package, and their requests go on using the Claude API version that was current when that major version was released. A newer API version appearing later doesn't change which one they use.

Take a copy built on a major version older than 13: it isn't using `2026-10-21`, because 13.0.0 is the first release that does. Moving customers to a newer API version means upgrading the SDK to a new major version and shipping that build.